**Shorter model instances in Ruby on API version 2026-10-21**

Model instances get their fixed type automatically in Claude Ruby SDK v2. A required `type` with a single possible value now has a default, and the enum constants that named those values no longer exist, almost all of them on Managed Agents classes under `Anthropic::Beta`. Code that referenced `Anthropic::Beta::Sessions::BetaManagedAgentsTextBlock::Type::TEXT` can drop the keyword when constructing the object. The default does not extend to hash requests.

```ruby
Anthropic::Beta::Sessions::BetaManagedAgentsTextBlock.new(text: "Hello Claude!")
```